Task 1 (Company Research) of the initiating-coverage skill, found in the equity-research plugin of Anthropic's financial-services GitHub repository, produces a report with nine sections in a set order:

1. Company Overview
2. Company History
3. Management Team
4. Products & Services
5. Customers & Go-to-Market
6. Industry Overview
7. Competitive Landscape
8. Market Opportunity (TAM)
9. Risk Assessment

TAM stands for total addressable market. The template's table of contents lists the nine in this sequence, and the body of the report follows it.